**Q: If I add the Adspirer Marketing Analytics plugin to Claude, could it pause my campaigns or change my budgets?**

According to its listing, no. Adspirer Marketing Analytics, a plugin in the Claude marketplace made by Adspirer, provides read-only marketing and advertising analytics, and the listing states, "It never changes your accounts." The plugin works from Claude through Adspirer's hosted Analytics MCP server. It is built for reading and analysis: reporting performance, diagnosing funnels and attribution, auditing conversion tracking, finding wasted spend and researching competitor ads. Where it proposes a fix, as the `/wasted-spend` command does, the review itself is still described as read-only.